**Q: Maintainers enforce the claude-for-legal conduct rules, so presumably they're exempt from the penalties?**

They aren't. According to the Code of Conduct of Anthropic's GitHub repository anthropics/claude-for-legal, maintainers who do not follow or enforce the code may face the same consequences as other participants. Failing to enforce it counts, as does failing to follow it. Three consequences are named for participants who violate the code: they may be warned, temporarily banned, or permanently removed from project participation. Which of these applies is determined by the project maintainers.